**Did Anthropic release some kind of self-hosted gateway for Claude Code? When did it come out?**

Yes. On June 29, 2026, Anthropic introduced the Claude apps gateway for Amazon Bedrock and Google Cloud. It is a self-hosted control plane for Claude Code: an organization runs it on its own infrastructure, and it sits between developers and the service that provides inference, handling sign-in, policy and usage reporting. Anthropic said in the announcement that the gateway was available at that time, and it gave instructions for deploying it and rolling it out to developer machines.